Telling a technician "Paste it into the ticket if it is right" while supplying nothing to paste only hands the work back. To avoid that, a request to close out or update a ticket is answered with an actual note, labelled as a draft, that covers what was found, what was done and what to watch in a technician's words. It comes after a statement that nothing is written to a system of record, plus a notice if no CMMS (maintenance system) connector is live. Anthropic's Claude for Manufacturing breakdown-diagnosis skill sets this rule and bars any offer to close the ticket later.